**Claude's fetch tool reaches our wiki unauthenticated, yet the credential saved fine. Bug?**

*The create call returned an `apc_` ID, so I took that as proof the host was covered.*

That's expected behavior. The Claude Tag API (beta, for Claude Enterprise organizations only) stores a host in a credential's `allowed_hosts` list even when the credential will never be used for it. Credentials don't apply to requests that domain entries don't cover. When Claude runs in an environment that Anthropic hosts, those uncovered requests include anything from Claude's fetch tool, as well as requests to GitHub. A successful save tells you that the fields were accepted, not that a particular request will carry the secret.